A landscaping contractor improved a property, the owner kept the improvements, and no payment came. The contractor's attorney needs to see what a claim for that value involves. The claim-chart skill in Anthropic's claude-for-legal repository has a baseline template for unjust enrichment or quantum meruit, drawn from the Restatement (Third) of Restitution and Unjust Enrichment. It asks for a benefit the plaintiff conferred on the defendant, the defendant's knowledge of the benefit (in some jurisdictions), and acceptance and retention under circumstances making it inequitable to keep the benefit without payment. The template cautions that elements and availability vary significantly. Some jurisdictions require the absence of an adequate legal remedy. Some do not recognize a standalone claim when a valid contract governs the same subject matter. The attorney checks local law before mapping.